# Decision guide: branching on Update Bundle Plugins errors

Code that changes the Plugins held by a Claude Tag Bundle through the Claude API's beta Update Bundle Plugins method has two signals to branch on when a call fails: the HTTP status and the endpoint's own error code.

**Should you branch on the status alone?** The status is coarse, because twelve codes share three statuses. The finer signal is the string at `error.details.error_code` in the response body. With the body saved to a file, `jq` extracts it:

```bash
jq -r '.error.details.error_code' response.json
```

**Which codes go with which status?**

| Status | Values of `error.details.error_code` |
|---|---|
| 400 | `bundle_attachment_not_supported`, `bundle_on_call`, `cmek_not_ruled_out`, `cmek_operation_unsupported`, `plugin_limit_exceeded`, `plugin_not_available` |
| 403 | `api_key_scope_missing`, `claude_tag_writes_not_enabled`, `compliance_configuration_restricted`, `organization_level_scoped_api_key_required`, `remote_sessions_not_enabled` |
| 409 | `slack_channel_set_up_settings_conflict` |

**When is the status nearly enough?** HTTP 409 has one endpoint-specific code, `slack_channel_set_up_settings_conflict`. HTTP 403 has five and HTTP 400 has six, so a handler that reports only "403" or "400" hides which case occurred.

**Which codes point at the request's list?** Two do. `plugin_not_available` means that the update adds a Plugin not available to the organization. `plugin_limit_exceeded` means that the update adds an entry and the list would hold more distinct entries than the limit.

**Do you need a default branch?** Yes. Like any Claude API method, this one can also return the general HTTP errors, so the handler needs a path for failures that match no row of the table.